Emeka has just rolled out a setting that lets a biotech team create remote machines from Claude Desktop for Claude Code, and he wants proof before he announces it.

After deploying `sshHostCommands`, he opens Desktop's environment selector on a test computer and looks under **SSH** or **Other machines**. There are three possible results:

- An item named after the entry, such as **Create Dev box**, means users can select it to create a machine and connect.
- A gray item shows its reason when he hovers over it.
- No item calls for four checks: where he put the key (Claude Code's MDM policy or managed settings file, because server-managed settings are ignored), that local sessions are on, that `sshHostAllowlist`, the list of approved SSH hosts, isn't empty, and that the computer meets the version and account requirements for `sshHostCommands`.